During an end-of-project cleanup, an operations technician has one identifier written on a ticket. She wants to look up that single item on the Claude platform, confirm it is the right one, and then retire it.

The identifier belongs to a tunnel, and the research-preview Tunnels API addresses one tunnel by placing its ID in the path where `{tunnel_id}` appears. Get Tunnel retrieves it:

```
GET /v1/tunnels/{tunnel_id}
anthropic-beta: mcp-tunnels-2026-06-22
```

Archive Tunnel archives it, using POST with `/archive` added to the same path:

```
POST /v1/tunnels/{tunnel_id}/archive
anthropic-beta: mcp-tunnels-2026-06-22
```

She runs the GET first to check the tunnel and sends the POST afterward. Both requests need the `anthropic-beta: mcp-tunnels-2026-06-22` header, and because the Tunnels API is in research preview, either endpoint may change without a deprecation period.